**`tool_search_tool_regex`: patterns and what they hit**

`tool_search_tool_regex` (type `tool_search_tool_regex_20251119`) is the Claude API search tool through which Claude 4.5 and later models look for tools with Python `re.search()` patterns, not sentences. Uppercase and lowercase letters are treated alike. Typical patterns behave as follows:

| Pattern | Matches |
|---|---|
| `"weather"` | Tool names and descriptions containing "weather" |
| `"get_.*_data"` | Tools such as `get_user_data` and `get_weather_data` |
| `"database.*query\|query.*database"` | The two words in either order |

In the last row the backslash only escapes the table's column separator; the pattern itself is `"database.*query|query.*database"`.